A tech lead named Hana wanted her whole team's Claude Code sessions to stop asking routine questions, so she committed a starting mode of `auto` to the repository's `.claude/settings.json`. Teammates pulled the change, and their sessions didn't start in auto mode.

The key she used, `permissions.defaultMode`, sets the permission mode for new sessions and can go in any settings file: user, project, local, or managed. Two of its values are exceptions. `auto` and `bypassPermissions` don't take effect from project settings (`.claude/settings.json`) or local settings (`.claude/settings.local.json`). Each developer who wants auto mode sets it in `~/.claude/settings.json` instead:

```json
{
  "permissions": {
    "defaultMode": "auto"
  }
}
```

A colleague may remember a repository file turning on `bypassPermissions`. Before Claude Code v2.1.257, that value took effect from any file. From that version on, project and local files can't set it.